A video producer in Auckland pays several freelancers and has heard that paying someone 600 or more triggers paperwork. She asks whether the number applies to her. The currency and locale rule in Anthropic's Small Business plugin says a legal threshold names its law. The 1099-NEC 600 line is US federal law. A skill that uses it must say so and must apply it only when the stored `Country` field is US. In the rule's words, there is no generic "contractor threshold"; the number belongs to a regime.

Deadlines work the same way. "Due 15 September" is a US federal estimated-tax date, and it appears only on the US path. With her `Country` set to NZ, the producer's output should neither apply the 600 line nor show that date.